Gustavo has a promising molecule that needs improving. He wants to see its close chemical relatives, learn how small structural changes affect activity, and check whether it looks like a workable drug.

The ChEMBL connector in Claude supports this compound optimization and structure-activity relationship (SAR) analysis, the study of how structure affects activity. After connecting ChEMBL, he can model his requests on these prompts:

- "Find structural analogs of imatinib with similarity > 85% and compare their target selectivity profiles"
- "What are the ADMET properties for aspirin? Does it pass Lipinski's Rule of Five?"
- "Show me compounds similar to this SMILES structure: CC(=O)Oc1ccccc1C(=O)O, and compare their bioactivity against cyclooxygenase"

SMILES is a text notation for chemical structure, so Gustavo can paste the string for his own lead compound in place of the example.